**Q: What outline does Anthropic's ic-memo skill use for an investment committee memo?**

The ic-memo skill in the anthropics/financial-services repository, part of the valuation-reviewer agent plugin, sets a standard format of nine sections for a private equity investment committee memo. They run in this order:

I. Executive Summary
II. Company Overview
III. Industry & Market
IV. Financial Analysis
V. Investment Thesis
VI. Deal Terms & Structure
VII. Returns Analysis
VIII. Risk Factors
IX. Recommendation

The memo opens with a one-page summary and closes with the call on the deal. If the user provides the firm's own standard memo template, the skill tells Claude to use that template.